Reading an organization's activity records through the Compliance API is possible with either of two Anthropic credentials. One begins with `sk-ant-admin01-` and is an Admin API key; the other begins with `sk-ant-api01-` and is a Compliance Access Key. Whichever one is sent to the Activity Feed (`/v1/compliance/activities`), it needs one specific permission scope, whose name is `read:compliance_activities`.